**Blocking Purview-labeled email and files**

The Microsoft 365 connector in Claude Desktop on 3P (third-party) can be kept away from Outlook email and from OneDrive and SharePoint files (Word, Excel, PowerPoint, PDF and MP4) based on their Purview labels. App version matters here: a device running an older version may block files alone or may block nothing, so the first step is updating every device. The labels then go in the `sensitivityLabels` array of the `microsoft365` entry in `managedMcpServers`.